**I saw `output_schema` in Anthropic's agent-sdk-workshop. That's the official option name for getting validated JSON from the Python Claude Agent SDK, right?**

Don't rely on it. The workshop uses `output_schema` only conceptually, to show where the schema goes:

```python
options_kwargs["output_schema"] = output_schema
```

The dependable part is the route. For structured outputs, where the model returns JSON validated against a schema you define, the Python Claude Agent SDK receives that schema through `ClaudeAgentOptions`. The exact parameter name may vary by SDK version. Before writing real code, open the Python SDK reference for `ClaudeAgentOptions` and search for "structured" or "schema" to find the current name.